An IT administrator at a pharmaceutical company is asked to roll out an AI research tool to several hundred scientists. He wants to know which account controls he gets and whether he can decide which features are switched on.

Claude Science is available on Anthropic's Enterprise plan with SSO (single sign-on), SCIM provisioning for managing user accounts, custom roles, usage analytics and the Compliance API. The plan also gives control over features such as connectors, skills, remote compute and package mirrors. Because Claude Science is currently in beta, Anthropic advises admins to review the documentation before rolling it out. That documentation covers getting started, connecting tools and compute, and admin setup for Team and Enterprise, and Anthropic's sales team can discuss his team's requirements.